The system prompt for a travel agency's booking assistant has swollen over a year. It now holds procedures for group bookings, cruise changes and lost luggage, and Ken, who maintains it on the Claude API, sends all of them even when a customer only asks about a departure time.

Skills address this. They apply progressive disclosure, the practice of keeping context out of the prompt until the model needs it, to instructions. Tool search does the same for tool definitions. Ken moves parts of the system prompt behind a skill, such as the lost luggage procedure, and those instructions load only when a task calls for them. On other tasks the tokens stay out of the prompt.

Deferring can add an extra call or more tokens downstream, so Ken should check the reorganized prompt against his eval.